**Exactly which fields does redacting a memory version wipe? I assume only the text goes and the path stays.**

The path goes too. Redacting a historical memory version (one of the immutable `memver_...` snapshots in a Claude Managed Agents memory store, a public beta feature) clears four fields: `content`, `content_sha256`, `content_size_bytes` and `path`. Everything else on the version stays.

That split preserves the audit trail. The actor who made the change and the timestamps remain, and the version additionally records `redacted_at` and `redacted_by`. Afterward you can still tell who changed something and when, while the version no longer shows the text, its hash, its size or its path. The Python SDK call is:

```python
client.beta.memory_stores.memory_versions.redact(version_id, memory_store_id=store.id)
```